**Q: I'm writing onboarding notes for my team, and I put down that Claude Code's first-run setup has Dark mode selected by default. Is that still correct?**

That line needs updating. Claude Code 2.1.326 (November 16, 2026) changed first-run setup to preselect the "Auto (match terminal)" theme instead of Dark mode. A teammate who goes through first-run setup on that version and accepts the preselected option gets "Auto (match terminal)". Your notes should name that theme as the preselected one. If some teammates see Dark mode preselected instead, have them run `claude --version`, since Dark mode was the preselection before 2.1.326.